"What is this dated string for?" asks an intern who is reading the request settings of a laundromat chain's machine-repair assistant. She points at `managed-agents-2026-04-01` and wonders whether it is a model name or a leftover build tag.

It is neither. The string is a beta header value. On Claude Platform, beta headers give a developer access to experimental features and new model capabilities before they become part of the standard API.

The repair assistant needs one because it is stored as an agent in Claude Managed Agents. An agent is a reusable, versioned configuration that bundles the model, system prompt, tools, MCP servers and skills used during a session. Agent configurations are a beta feature, and `managed-agents-2026-04-01` is their required header. The model is chosen elsewhere, in the agent's `model` field, with an ID such as `"claude-opus-5-6"`.